**First week with the Claude API. I have a long set of instructions in `$longSystemPrompt` and heard they can be cached. What does a complete request look like in PHP?**

Here is a full call with the Anthropic PHP SDK on Claude Opus 5.6:

```php
use Anthropic\Client;

$client = new Client();

$message = $client->messages->create(
    model: 'claude-opus-5-6',
    maxTokens: 16000,
    system: [
        ['type' => 'text', 'text' => $longSystemPrompt, 'cacheControl' => ['type' => 'ephemeral']],
    ],
    messages: [['role' => 'user', 'content' => 'Summarize the key points']],
);
```

Two details matter for prompt caching. The `system:` argument takes an array of text blocks, each with a `type` of `text` and the `text` itself. The `cacheControl` key, which is the cache marker, belongs on the last of those blocks. This example has one block, so that block is the last one and carries the marker.